**Q: How would someone reading my `/claude-api hillclimb` report spot overfitting?**

They would see it in the train and test columns of the per-round table. Train is the set of eval cases whose failures you read while improving the Claude app, and test is the held-out set you never open. With the two scores next to each other for every round, the table shows the generalization-gap trajectory: how the distance between them develops as the loop goes on. A train score that keeps climbing while the test score stays flat is one form of divergence. When the columns diverge round over round, state that explicitly in the report text, so the reader doesn't have to work it out from the numbers.